A `Setup` hook's matcher in Claude Code selects which CLI flag the hook responds to. The matcher is the value Claude Code checks before passing an event to a hook handler, and `Setup` has two values. `init` covers both `claude --init-only` and `claude -p --init`, while `maintenance` covers `claude -p --maintenance`. The `-p` flag in these commands selects non-interactive mode.

```json
"matcher": "init"
```

```json
"matcher": "maintenance"
```